Automatic activation on every new session, with no step beyond installation, is how one Claude marketplace plugin delivers educational insights about code. The mechanism behind this is a session hook: the plugin ships with a SessionStart hook, which fires whenever a session begins. The plugin built this way is Explanatory Output Style, which recreates the deprecated "Explanatory" output style in hook form.